**A whitespace warning on a Claude Code command hook**

Writing `"command": "node script.js"` next to an `args` list makes Claude Code log a warning, since the whole string is treated as an executable name and spawning it will fail. Keep `node` in `command` and shift the rest into the list:

```json
{
  "type": "command",
  "command": "node",
  "args": ["script.js"]
}
```

Spaces alone aren't the problem; `C:\Program Files\nodejs\node.exe` is an absolute path to a single executable and passes without a warning. The check targets bare names lacking a path separator, and it applies to exec form, where `args` is present.